**Q: We have one organization on Claude Enterprise and a smaller one on Team. As I understand it, only the Enterprise side can share a plugin with a whole group, and an admin has to allow it first. Have I got that right?**

You have. According to Anthropic's Claude changelog, Enterprise plans can share a plugin with groups once an admin turns that on, and the option isn't available before then. On the Team plan, people share a plugin with specific colleagues in their organization. Enterprise users can share with specific people as well, so group sharing is an additional option on that plan. Sharing with individuals is governed separately, by the organization's skill sharing setting.